A grant-writing tool for small charities offers a "best quality" button that pushes effort to its top level, while a separate speed option skips reasoning. Users who pick both get no draft at all.

Those two choices conflict on the Claude API. With thinking off, Claude Opus 5, Claude Sonnet 5.5 and Claude Haiku 5.5 do not support `xhigh` or `max` in `output_config.effort`. The request fails with a 400 `invalid_request_error`:

```text
output_config.effort '{level}' is not supported when thinking is disabled on this model. Use effort 'high' or below, or enable thinking.
```

Thinking counts as off with `"disabled"` and also with `"between_tools"`, the type that Claude Sonnet 5.5 takes. The tool can cap effort at `high` whenever the speed option is selected, or use adaptive thinking (`{"type": "adaptive"}`) for best-quality drafts.